**Bradley Axen on tools for model orchestration**

Bradley Axen, Head of AI Capabilities at Block, argued in October 2026 that model orchestration, where a frontier model tackles a big problem and smaller models fill in details, calls for new tools. Some tools focus on a single conversation, he said, and the interface "doesn't keep up with you having 45 agents working with you all the time." Block has multi-agent workflows in Buzz, its open-source workspace for human-agent teams. The company thinks the future is multiple people talking to many agents, with the organization picking efficient models for routine tasks and frontier models for bigger problems.